**Our chat UI lets people edit an old message or pick a different Claude model partway through. Any risk to the thinking blocks we resend?**

Yes, both features can cause a thinking block to be dropped. Even a model that keeps thinking from all earlier turns by default, such as Claude Sonnet 5.6, can lose a block after a model switch or an edit to the conversation history. The Claude API's preserved thinking rules govern when that happens.

A drop has a prompt caching consequence: cached messages miss from the dropped block onward. The drop itself doesn't affect cached tools and system prompt. If you use interleaved thinking, which puts blocks between tool calls, a drop can invalidate more of the cache.